Decisions on Enterprise Frontier Safeguards (EFS, in beta) applications come from Anthropic by email. Until then, the application's page in the Verification Portal, Anthropic's site for applying to programs, shows when to expect the decision and lists anything that the applicant needs to answer or try again. A company that plans to use EFS on its Claude requests prepares for the program requirements during the wait, since they can take time to meet.